**Q: I set up Brave as our search provider and hoped Claude would show pictures in its answers. It doesn't. What am I missing?**

Image search is off by default. In Claude Desktop on third-party (3P), it requires version 20.10192.0 or later and a built-in `websearch` server whose `provider` is `brave`. To turn it on, set `mcpAppWidgetsEnabled`, labeled **Interactive content**, to `true`. Claude can then search the web for images and show them in its answers in the Claude tab.

That key has a second effect that you should know before enabling it: it also turns on ready-made cards, and records of Claude's responses leave those cards out.